Eleven tools appear on one Claude marketplace listing for payment processing and financial infrastructure. Four of them begin with `stripe_api_`: `stripe_api_search`, `stripe_api_details`, `stripe_api_read` and `stripe_api_write`. The remaining seven are `stripe_implementation_planner`, `send_stripe_mcp_feedback`, `search_stripe_documentation`, `get_balance_summary`, `stripe_analytics`, `list_available_accounts_or_orgs` and `manage_stripe_accounts`. Together these make up the tool list of the Stripe connector for Claude, and the Stripe Model Context Protocol (MCP) server is what defines them.